While rewording a request in Claude Code, a technical writer named Oskar cut a sentence, then a file path, then another phrase. Now he wants the sentence back, and he is about to retype it from memory.

Retyping isn't needed, because the Claude Code prompt keeps text removed by word and line deletion shortcuts such as `Ctrl+K`, `Ctrl+U`, and `Ctrl+W`. Pressing `Ctrl+Y` pastes the text he deleted most recently. Since the sentence was an earlier cut, he follows `Ctrl+Y` with `Alt+Y`, which cycles through previously deleted text until the piece he wants appears.

The order matters: `Alt+Y` is used after a paste with `Ctrl+Y`. On macOS, `Alt+Y` also requires the terminal to be configured with Option as Meta, so Oskar has to enable that setting on his MacBook first.